The `bedrock-runtime` route lets an application call Claude on Amazon Bedrock with the `AnthropicBedrock` SDK client. Anthropic documents it as the legacy Bedrock integration, at `https://platform.claude.com/docs/en/build-with-claude/claude-on-amazon-bedrock-legacy.md`. Endpoints on this route come in two kinds, global and regional. Some features are not supported on it, and the guide lists them together with the client for each language and the model IDs to use.